A wealth adviser reading a draft model wants to compare, on one screen, how much the company earns and how much cash it generates under good, likely and bad outcomes.

The initiating-coverage skill, part of the equity-research plugin in Anthropic's anthropics/financial-services repository, defines a scenario output table in Step 8 of Task 2 (Financial Modeling). It has Bull, Base and Bear columns. Seven rows report the 2029E estimate year: revenue, EBITDA (earnings before interest, taxes, depreciation and amortization), EBITDA margin, net income, EPS (earnings per share), FCF (free cash flow) and FCF margin. An eighth row gives cumulative FCF for 2025-2029. Revenue, EBITDA, net income and both FCF amounts are labeled in $M, the margins appear as percentages, and EPS uses the format `$X.XX`.